`FileDownloadParams`, in the namespace `Anthropic.Models.Files`, is the input to `client.Files.Download` in the Anthropic C# SDK. Its `FileID` property identifies the file to fetch. The method is a binary-response method, so its result is an `HttpResponse` and not a parsed class. The SDK has methods of this kind for API responses that shouldn't necessarily be parsed, non-JSON data being one case.

```csharp
using Anthropic;
using Anthropic.Models.Files;

AnthropicClient client = new();

FileDownloadParams parameters = new() { FileID = "file_011CNha8iCJcU1wXNR6q4V8w" };

var response = await client.Files.Download(parameters);
```